**Can I put a Claude artifact inside a page on my own website instead of just linking to it?**

Yes, for a published chat artifact. That's a legacy artifact, made in a chat, that you've shared with the "Publish" button on a Free, Pro, Max, or Ultra plan.

Publish it first, then click "Get embed code" to get code you can paste into another website. In the Allowed domains field, enter the websites that can embed your artifact. Separate several sites with commas, for example:

```
example.com, example.org
```

List each website where you intend to paste the code.